Sessions in a Zoom App can break silently when the browser withholds cookies from the app's server. The cause is that Zoom embeds the app cross-origin in its embedded browser. The partner-built Zoom plugin's security guide gives the fix as two required options in Express `cookie-session`:

```javascript
sameSite: 'none',  // REQUIRED - Zoom embeds your app cross-origin
secure: true       // REQUIRED - SameSite=None requires Secure
```

These options produce the cookie attributes `SameSite=None` and `Secure`. The second cannot be skipped, since the first depends on it.